The two Mythos models split across Bedrock for per-message effort, the Messages API beta that sets a new effort level for later turns. Claude Mythos 5.1 is supported on Amazon Bedrock, and Claude Mythos 5.2 on Amazon Bedrock (`bedrock-runtime`), with no crossover. Both are also supported on the Claude API, Claude Models on Google Cloud (Anthropic managed and Google managed) and Microsoft Foundry (hosted on Anthropic). Claude Platform on AWS and Microsoft Foundry (hosted on Azure) list neither one.